To find out who enabled a workspace for a workload identity federation rule, look in the `FederationRuleWorkspace` object that the Claude API returns from Add Federation Rule Workspace. The actor appears as a tagged ID starting with `user_` or `svac_`, but only if it is known, so client code should be ready for a null value. The field that carries this information is `created_by_actor_id`.